**A teammate told me Managed Agents memory stores just don't work on Claude Platform on AWS. True?**

That's only true for one environment type. On Claude Platform on AWS, the blocked combination is a memory store plus a self-hosted environment (`config.type: "self_hosted"`). Try it and the request is rejected when you create the session, before any work reaches your worker.

Sessions on `cloud` environments, where Anthropic runs the container, attach memory stores on AWS the usual way. The same holds for `cloud` environments on Claude Models on Google Cloud (Anthropic managed). So if an agent on AWS depends on a memory store, point its sessions at a `cloud` environment.